Designing a database table for an internal admin dashboard, Hana looks for a primary key in the response she got after refusing a connector. She expected one record per employee who asked, each with its own ID, and sees neither.

The Claude API's Deny Connector Request endpoint, `POST /v1/organizations/connector_requests/{directory_connector_id}/deny`, returns a `BetaConnectorRequest` object, called a Connector Request. It gathers the requests that the organization's current members made for one directory connector into one object. It has no ID of its own and is addressed by `directory_connector.id`, the `mcpd_`-prefixed ID of the directory listing, so Hana keys her table on that.

The endpoint is in the beta Connectors API and needs `anthropic-beta: ce-connectors-2026-09-16`. Only Claude Enterprise organizations can use it; Claude Platform (Claude Console) organizations and those with HIPAA readiness enabled cannot.